# Worked example: reading eligibility labels under a Legacy ZDR arrangement

A team that calls the Claude API believes it has legacy zero data retention (Legacy ZDR) and wants to know what is retained. It starts by confirming the arrangement, which is done by checking the contract terms or asking the Anthropic account representative. It then sorts its features by their label in the feature eligibility table.

**"Yes (qualified)".** The team uses structured outputs, which carries this label. Such features are usable under Legacy ZDR. They keep a minimal, documented set of technical data and do not keep prompts or Claude's outputs.

**"No", and the requests succeed.** The team also uses the Batch API, the Files API and the code execution tool (`code_execution` on `/v1/messages`). Nothing blocks these requests, because under Legacy ZDR a "No" feature is blocked only where the table says so. All three are stateful: batches store jobs, the Files API stores files, and code runs in persistent containers. Using them steps outside Legacy ZDR for that specific data, and each feature's documented policy applies. For code execution, which is not HIPAA eligible either, container data is retained up to 30 days.

**"No", with retention ended by deletion.** Customer metadata sent to user profiles at `/v1/user_profiles` contains no prompts or outputs. It is retained according to standard policy until the team deletes the profile.

**Removing data from non-ZDR features.** The account representative is the person to contact about deletion options.

One rule applies across all labels. Data may be retained where law requires it, or where Anthropic's automated trust and safety systems flag it; for a flagged chat or session, the period for inputs and outputs can reach 2 years.